An intern copies the example script, sees tidy revenue numbers already filled in, and asks whether they can stay. They cannot, because they are illustrative sample data. In the initiating-coverage skill from Anthropic's anthropics/financial-services repository, Step 2 of Task 4 (Chart Generation) extracts the real chart data into Python.

Revenue by product and by geography comes from the Task 2 financial model, either extracted from Excel or defined manually. Margin series cover gross, EBITDA and free cash flow (FCF) margins. Discounted cash flow (DCF) sensitivity data comes from the Task 3 valuation. The sample series have one value per year:

```python
years = [2020, 2021, 2022, 2023, 2024, 2025, 2026, 2027, 2028, 2029]
product_a = [100, 120, 145, 175, 210, 252, 302, 363, 435, 522]
europe = [80, 95, 115, 140, 170, 204, 245, 294, 353, 423]
fcf_margin = [8.0, 11.0, 14.5, 18.0, 21.0, 24.0, 26.5, 28.0, 29.0, 30.0]
```

The intern replaces these values with the covered company's figures.